# The Voiceflow plugin for Claude: an overview

The Claude plugin marketplace on claude.com carries a listing for a plugin named Voiceflow. Its stated purpose has two steps: a user first connects Claude to Voiceflow, and then builds and improves agents with shared product guidance. The listing divides what the plugin contains into connectors and skills.

## Connectors

Each connector links the plugin to one web address. The Voiceflow plugin has two of them. The one named "Voiceflow" connects to mcp.voiceflow.com, and the one named "Voiceflow Knowledge" connects to www.voiceflow.com.

## Skills

Each skill is a named part of the plugin with a description of the work it covers. The listing shows six:

- voiceflow
- voiceflow-build
- voiceflow-debug
- voiceflow-environments
- voiceflow-evaluations
- voiceflow-functions

## The general skill

The first skill shares its name with the product and has the widest description of the six. It answers product questions and how-to questions about Voiceflow. It also covers hands-on work with agents and website widgets, which the listing spells out as five verbs: build, customize, deploy, inspect and debug. According to the listing, the voiceflow skill "Routes tasks to focused skills and cites current documentation for facts." The other five skills each carry a suffix that names a narrower area of work: building, debugging, environments, evaluations and functions.